**Code review: header output of an MCP Streamable HTTP client**

The change under review mirrors tool parameters marked `x-mcp-header` into `Mcp-Param-{Name}` headers. It is measured against Model Context Protocol SEP-2243 (created 2026-02-04, Final), a record of the accepted design that the current specification may have revised. Two test inputs produced incorrect headers:

```text
input " padded "            -> Mcp-Param-Text: =?BASE64?IHBhZGRlZCA=?=
input "=?base64?literal?="  -> Mcp-Param-Val: =?base64?literal?=
```

**First line.** Choosing Base64 is right. HTTP parsers typically strip leading and trailing whitespace, so any value that starts or ends with a space (0x20) or horizontal tab (0x09) MUST be encoded. The marker is wrong, because `=?base64?` and `?=` are case-sensitive and have to appear in lowercase.

**Second line.** This input is plain ASCII, so the client sent it unchanged. It begins with `=?base64?` and ends with `?=`, which is the sentinel pattern for encoded values. Servers and intermediaries that inspect encoded values MUST decode them, and they could not distinguish this literal from real encoded content. Clients MUST Base64-encode such strings.

Expected output:

```text
Mcp-Param-Text: =?base64?IHBhZGRlZCA=?=
Mcp-Param-Val: =?base64?PT9iYXNlNjQ/bGl0ZXJhbD89?=
```

**Before approval, confirm two more points.** The payload between the markers is Base64 of the value's UTF-8 representation. The rules also run in a required order: type conversion to a string, the whitespace check, ASCII validation against 0x20-0x7E, and the control character check for 0x00-0x1F and 0x7F. Edge whitespace, non-ASCII characters or control characters each lead to Base64.